**`updateSettings()` and the running session's effort level**

`updateSettings()`, a `Query` method in the TypeScript Agent SDK, saves `effortLevel` to the user settings file through the `"userSettings"` source (SDK v0.3.277 or later), but it leaves the running session alone. That session keeps its current effort level after the call. To change the live session too, also call `applyFlagSettings()`, which changes settings without restarting the query and is available only in streaming input mode:

```typescript
// q is the running Query
await q.applyFlagSettings({ effortLevel: "xhigh" });
```